**Q: For a cloud environment in `anthropic_beta_environments`, I expected both network modes to come with an allowed-hosts list. Do they?**

Only one does. In the Anthropic Terraform provider (public beta), `items.config.cloud.networking` is the network configuration policy of an Anthropic Cloud environment, and it has two network policy types: `limited` and `unrestricted`.

The `limited` type carries three read-only attributes. `allowed_hosts` lists the domains the container can reach, while the Booleans `allow_mcp_servers` and `allow_package_managers` permit further outbound access beyond that list. The schema for `unrestricted` lists no attributes, so it has no `allowed_hosts` and neither of the two Booleans.